**`allow-passthrough` for Claude Code notifications inside tmux**

`allow-passthrough` is the tmux option that lets Claude Code send notifications from a visible pane to Ghostty, Kitty, or iTerm2. Keep this line in `~/.tmux.conf` and restart Claude Code:

```bash
set -g allow-passthrough on
```

With this configuration, a pane in a window you aren't viewing sends no notification. Before Claude Code v2.1.326, or inside tmux older than 3.3, which has no `allow-passthrough`, set the Claude Code setting `preferredNotifChannel` to `"iterm2"`, `"kitty"`, or `"ghostty"`.